Fatima's Claude Code mod downloads build reports from an internal service. It worked until the service began forwarding requests to a different host, and now each download is turned away as unauthenticated even though her token is valid.

The cause is how `$.http.fetch` handles redirects in the mods API, the `$` object passed to a mod's hooks. It follows up to five redirects. When a redirect leads to a different origin, only four of the request headers the mod set are kept: `accept`, `accept-language`, `content-type`, and `user-agent`. All the others are dropped. Her `Authorization` header is one of those others, so it never reaches the new host, and a request that depends on it can fail after that redirect.

Fatima can point the mod at the new host's address directly, which removes the cross-origin redirect from the request.